**A better score with no change in behavior**

Imagine an edit meant to make a Claude-powered agent write to memory more often. The eval score shifts, yet the agent writes to memory exactly as often as before. The `/claude-api hillclimb` workflow reads this as likely random variation or a side effect of the eval harness, and it holds off on layering further edits until the cause is identified. The figure that exposes the mismatch is the engagement rate, the frequency with which the mechanism fired, tracked separately from the score.